**Which Anthropic PHP SDK release changed the user profiles default**

On 2026-08-20 the PHP library for Anthropic's API moved its default to the user profiles beta named `user-profiles-2026-08-18`. Two beta additions came with that move. Message threads gained support, in beta, and beta message responses gained a field called `input_transformations`. The release that carried these three changes was Anthropic PHP SDK (`anthropics/anthropic-sdk-php`) version 0.43.0.